**To pass Zoom's endpoint URL validation, I only need to echo the plainToken back, correct?**

Echoing it alone is not enough. Zoom's CRC (Challenge-Response Check) validation expects status 200 and a JSON body containing both `plainToken` and `encryptedToken`. The `encryptedToken` is the `plainToken` hashed with HMAC-SHA256, keyed by your webhook secret token and written as a hex digest. The Zoom plugin's webhook server example, in Anthropic's knowledge-work-plugins repository, does it in Node.js as follows, where `WEBHOOK_SECRET_TOKEN` holds the secret:

```javascript
const { plainToken } = req.body.payload;

const encryptedToken = crypto
  .createHmac('sha256', WEBHOOK_SECRET_TOKEN)
  .update(plainToken)
  .digest('hex');

res.status(200).json({
  plainToken,
  encryptedToken
});
```